**Q: I run a small bakery and keep hearing that I should be "using AI." Does Anthropic have any training made for people like me, not for programmers?**

Yes. Claude Academy offers a course called "AI Fluency for small businesses." Its audience is small business owners who want to bring AI tools and capabilities into their business operations, so a bakery owner is the kind of learner it addresses. The course opens with a lesson that includes a 4-minute video introducing the program, explaining why AI Fluency is important for small business owners, and previewing what you will learn. From there you practice by working directly with a language model such as Claude, Anthropic's AI assistant.